**How Claude learns what a skill's extra files contain**

For Claude to open the right file at the right moment, it has to know what each file in a Claude Code skill's directory holds. The skill author supplies that knowledge with Markdown links that pair a purpose with a file name:

```markdown
- For complete API details, see [reference.md](reference.md)
- For usage examples, see [examples.md](examples.md)
```

These lines belong in `SKILL.md`, the skill's required main file, for example beneath a heading written as `## Additional resources`.